**Q: I sent Claude a message through the API, then a follow-up in a second call, and the follow-up was treated as if the first exchange never happened. Doesn't the server remember my chat?**

By default it doesn't. The Claude Messages API is stateless, which means each request stands alone and the earlier turns are not carried over for you. For a multi-turn conversation, send the whole history in `messages` on every call, both the user turns and the assistant replies. The exception is when you use a message thread.

In Python, with `client = anthropic.Anthropic()`, a follow-up looks like this:

```python
response = client.messages.create(
    model="claude-opus-5-6",
    max_tokens=16000,
    messages=[
        {"role": "user", "content": "My name is Alice."},
        {"role": "assistant", "content": "Nice to meet you, Alice."},
        {"role": "user", "content": "What's my name?"},
    ],
)
```